A community forum built in PHP looks up Claude models in two places: one call names its arguments, and an older one passes them by position. Both need attention in the PHP SDK for Claude API version `2026-10-21`.

There, `$client->models->retrieve()` and `$client->models->list()` no longer take `betas`. The named call throws `Error: Unknown named parameter $betas`. To send beta headers, call the same method on `$client->beta->models`:

```php
// Before
$page = $client->models->list(betas: [$beta]);

// After
$page = $client->beta->models->list(betas: [$beta]);
```

The positional call is affected differently. With `betas` removed from both non-beta methods, `workspaceID` and `requestOptions` each move up one place, so the argument order must be adjusted. The beta methods return `BetaModelInfo`, while the non-beta ones return `ModelInfo`.